An operations analyst named Grace wants a Python script that hands Claude a PDF task, offers every packaged procedure her team has written, and pre-approves common tools.

The Python Claude Agent SDK does this with Agent Skills. `setting_sources` loads skills from the filesystem, `skills="all"` lets Claude invoke every discovered skill, and `allowed_tools` pre-approves tools that skills commonly need:

```python
import asyncio
import os

from claude_agent_sdk import query, ClaudeAgentOptions


async def main():
    options = ClaudeAgentOptions(
        cwd=os.getcwd(),
        setting_sources=["user", "project"],
        skills="all",
        allowed_tools=["Read", "Write", "Bash"],
    )

    async for message in query(
        prompt="Help me process this PDF document", options=options
    ):
        print(message)


asyncio.run(main())
```

Because `cwd` is the process's working directory, Grace must run the script inside a project that has a `.claude/skills/` directory there or in any parent up to the repository root.